# Summarizing Long Documents with Claude: Scope of the Cookbook Guide

Summarization is the natural language processing task of condensing a large amount of text into a shorter, more digestible form while keeping its key information. The Claude Cookbook treats it in "Summarization with Claude", a guide by Alexander Bricken published on August 7, 2024. Its main subject is legal documents, which tend to be long and tedious to read, especially where fine print and legal terminology pile up.

The guide's main topics are these:

- writing prompts that produce effective summaries
- pulling specific metadata out of a document
- working with documents that exceed typical token limits
- measuring summary quality with automated methods, such as ROUGE scores and Promptfoo custom methods
- raising summarization performance through repeated improvement

It also closes with general tips on optimizing a summarization workflow.

After setup and data preparation, the techniques build on one another. Basic summarization comes first, followed by multi-shot basic summarization and then a set of advanced techniques. The last technique is Summary Indexed Documents, an advanced approach to RAG (retrieval-augmented generation). Evaluations and iterative improvement follow the techniques, ahead of the conclusion and best practices.

Evaluation receives a warning at the very start. Judging a summary is notoriously difficult because, unlike many other natural language processing tasks, summarization often has no clear-cut, objective metric. Readers differ in what they value, which makes the judgment highly subjective. Which summary counts as "best" shifts with the use case, the target audience and the level of detail wanted, so two teams summarizing the same contract with Claude may reasonably prefer different outputs.